While preparing an onboarding guide, a technical writer wonders whether to copy Zoom request paths from sample workflows or from a reference table. For the Zoom Quality Management API, the Zoom plugin in Anthropic's knowledge-work-plugins repository assigns each place a role. Its rest-api skill's `quality-management.md` file says that its endpoint methods and paths are generated from the official Zoom API Hub `paths` object, and that the file is meant for endpoint discovery and inventory, meaning finding out which endpoints exist.

The same file says to use the skill's `../examples/` folder "for orchestration patterns, not as the canonical source of path names." The writer therefore takes a path such as `/qm/evaluation/{evaluationId}` from `quality-management.md`, since it derives from Zoom's official document, and turns to `../examples/` only for orchestration patterns.